Helen, a desktop administrator at a manufacturer, emailed developers a Claude Code configuration file and asked them to copy it into place. Half did, and two edited it afterwards.

Endpoint-managed settings fit, since IT deploys them directly to devices. Helen uses a device management (MDM) or configuration tool such as Intune, Jamf, SCCM or Puppet to push `managed-settings.json` to all developer machines at these paths:

- macOS: `/Library/Application Support/ClaudeCode/managed-settings.json`
- Linux: `/etc/claude-code/managed-settings.json`
- Windows: `C:\Program Files\ClaudeCode\managed-settings.json`

She then protects the file with OS-level permissions so end users cannot modify it.

One exception matters on Claude Enterprise. Server-managed settings from the admin console are checked first, and if they deliver any keys at all, her endpoint-managed file is ignored entirely. Running `/status` in Claude Code shows which managed source is active.